**Did the work pass, or did the program just finish?**

Whether every agent succeeded and whether the program reached its end are separate questions for a workflow run, one execution of an agent-written program in the Claude Managed Agents beta. The events of each of the run's threads answer the first, so read them to locate failed work. The second is all that this `result` answers, and it can appear after failed thread work or a thread that could not be created:

```json
{"type": "completed"}
```